Pressing `Enter` on a file in Claude Code's earlier diff viewer (`/diff` outside fullscreen rendering, with `cc-plugin-diff` disabled) now opens its diff through `select:accept`. Prior to v2.1.283, the file list took no notice of `Select` bindings and used a separate action for this step. An existing `keybindings.json` entry for that older action still functions, treated in the file list as `select:accept`. The older action's name is `diff:viewDetails`.